**Q: My understanding is that the CoinDesk connector for Claude only gives spot prices for crypto. I trade derivatives, so is it of no use to me?**

Spot prices are only one part of its coverage. The Claude marketplace listing for the CoinDesk Data & Indices Connector says that it gives access to regulated indices, benchmarks, spot prices, futures data and options data across leading exchanges. The same description names four kinds of data that are included: funding rates, open interest, orderbook depth and trade history. Futures and options are both derivatives, and both appear in that description alongside the spot prices, so a derivatives trader's markets are within what the listing claims to cover.